Turning measurement findings into an enablement plan was the final topic that Anthropic promised in a session on AI Fluency. Earlier items on the same list included an explanation of what AI Fluency is and lightweight methods by which an organization can begin gathering measurements of it in its own environment. These topics belonged to the webinar "Measuring AI Fluency at Your Organization," which Anthropic set for October 13, 2026.